**Telling which profile a set of Google data controls belongs to**

An application that handles key and bucket settings for several user profiles on Google Cloud's Agent Platform can match each Claude API response to its owner through an ID that begins with `uprof_`. That ID is the `user_profile_id` field. It appears at the top level next to `cmek`, `storage`, `bucket_label_value`, `updated_at` and `type`, whose value is `google_managed_data_controls` every time. These six fields form the Google-managed data controls object, which the beta endpoint `GET /v1/user_profiles/{user_profile_id}/providers/google/data_controls` returns.